**Side by side: compaction and refusal fallbacks in the Anthropic Python SDK**

Two beta features of the Claude API move work from the application to the server. Both use `client.beta.messages.create()`, yet they solve unrelated problems.

| | Compaction | Server-side refusal fallback |
|---|---|---|
| Problem | The conversation is long | The model declines on policy grounds |
| Trigger | Input tokens reach the compaction trigger (default 150K) | A policy decline |
| Server action | Summarizes earlier context | Re-runs the same request on a fallback model within the same call |
| Beta flag | `compact-2026-01-12` | `server-side-fallback-2026-07-01` |
| Parameter | `context_management` | `fallbacks` |

A compaction request on Claude Opus 5.6, a supported model, looks like this. Its `response.content` must be appended whole to the history, so that the returned `compaction` block goes back on later requests.

```python
response = client.beta.messages.create(
    betas=["compact-2026-01-12"],
    model="claude-opus-5-6",
    max_tokens=16000,
    messages=messages,
    context_management={"edits": [{"type": "compact_20260112"}]},
)
```

The next request runs on Claude Fable 5.2 and names Claude Opus 4.8 as the model that takes over:

```python
response = client.beta.messages.create(
    model="claude-fable-5-2",
    max_tokens=16000,
    betas=["server-side-fallback-2026-07-01"],
    fallbacks=[{"model": "claude-opus-4-8"}],
    messages=messages,
)
```

Fallbacks are opt-in. A refused request that omits `fallbacks` simply stops, so code for `claude-fable-5-2` should include the parameter by default. Availability has limits: the Batches API rejects `fallbacks`, the parameter is unavailable on Amazon Bedrock, Vertex AI and Microsoft Foundry, and it is not listed for Claude Platform on AWS. On those platforms, register the client-side `BetaRefusalFallbackMiddleware` on the client.